**Company-account sign-in to an LLM gateway in Claude Code**

Company-account sign-in lets Claude Code developers authenticate to their organization's LLM gateway through its identity provider instead of using a gateway key. It requires Claude Code v2.1.347 or later. Two conditions apply to the gateway: developers reach it through `ANTHROPIC_BASE_URL`, and it accepts tokens from the identity provider. Microsoft Entra ID and Okta are supported, along with other OpenID Connect providers that don't require a client secret.